**Doesn't `optional` already mean the field can be nil?**

In my `Anthropic::BaseModel` class (Anthropic Ruby SDK) I marked a field `optional` because I figured that lets it be `nil`. Is that right?

**Answer:** It isn't. `optional` controls whether a field may be omitted, while `nil?: true` controls whether it accepts `nil`, and you can add `nil?: true` to any field. That gives four combinations:

- `required :field, Type` must be provided and cannot be nil.
- `required :field, Type, nil?: true` must be provided, though its value can be nil.
- `optional :field, Type` may be omitted, but cannot be nil when it is provided.
- `optional :field, Type, nil?: true` may be omitted or be nil.

```ruby
class Passenger < Anthropic::BaseModel
  required :name, String                                          # Cannot be nil
  required :seat, Anthropic::EnumOf[:window, :aisle], nil?: true  # Can be nil
  optional :bags, Integer, nil?: true                             # Optional AND nullable
end
```